**Why is it `message.id()?` here when I write `message.id` everywhere else?**

*Inherited some Anthropic Rust SDK code, and one match arm uses parentheses and a question mark:*

```rust
Err(CallError::Decode(error)) => {
    if let Some(message) = error.unvalidated::<Message>() {
        println!("{}", message.id()?);
    }
}
```

That arm handles a response that didn't match its expected type. The SDK (beta) validates each response, and a mismatch comes back as `CallError::Decode(error)` in place of a normal `Message`. Calling `error.unvalidated::<Message>()` gives you an `Option`, hence the `if let Some`. The value inside hasn't passed validation, so you read it one field at a time through methods that can fail, which is why `id()` needs `?`. A successful `Ok(message)` is fully typed, so plain `message.id` works there.